Someone who wants to look up a forecasting question from within Claude, read a probabilistic forecast together with its reasoning, or go back over historical forecasts can turn to Mantic. The Claude marketplace lists Mantic under the tagline "Explore judgemental forecasts", with an option to add it to Claude. By the listing's own account, Mantic also helps users explore curated dashboards and examine cumulative probability distributions.